Import order decides whether `respx` and `pytest-httpx` can see Anthropic Python SDK calls under `pytest`. These tools patch `httpx`, the SDK runs on the fork `httpx2`, and `httpx2.alias_httpx()` redirects `import httpx` to the fork. It must be called before `httpx` is first imported. Because the two plugins import `httpx` first, an alias call in `conftest.py` arrives too late. A small module of your own, here named `httpx_alias_setup`, solves it when loaded through `python -m pytest -p <module>`.

```python
# httpx_alias_setup.py
import httpx2

httpx2.alias_httpx()
```

```bash
python -m pytest -p httpx_alias_setup
```